The owner of a twelve-person landscaping supply business has read about large companies handing work to AI systems that act on their own. She has two questions: is her firm too small for this, and what must she think through before trying it?

On the first, Anthropic's guide "Building Effective AI Agents" says that AI agents, language model systems that direct their own processes and tool use, open up countless possibilities for organizations of every size and sector. On the second, it adds a caution: implementing them requires careful consideration of three things. These are architecture patterns, cost management and operational governance. Architecture patterns in the guide range from single agents to multi-agent orchestration, and it offers guidance on matching a specific problem to the right pattern or patterns. Her planning list therefore has three headings: design, cost and governance.